**Design note: reporting a cost review of a small Claude API application**

This note covers how to write up a cost-optimization pass for a low-spend internal tool built on the Claude API. The report sizes each applicable lever by its savings ceiling, the upper limit on what it could remove from the bill, and shows the profile evidence behind each number. Two entries illustrate the format.

*Input hygiene.* The entry states what share of input spend goes to reference material, tool schemas or oversized media that could be removed or deferred. For a tool with a short prompt, few tool definitions and no media, that share is minor.

*Effort and model choice.* The entry applies the published tradeoff curves from Anthropic's Cost Optimization page to the places where spend is most concentrated. It appears as a range and never as one figure, because no eval has yet shown what the change would do to output quality.

The wording of the report keeps expectations apart from outcomes. Ceilings and expected savings are planning numbers. A figure becomes a result only when it is measured during validation of a specific change, so the report does not describe any ceiling as money saved.

The report also says where the shortlist ends. Validating a lever takes paid runs and engineering time, and a lever that could not repay them is left off. With a small bill, that cut may remove every entry. In that case the conclusion is stated plainly as "nothing here is worth changing". That statement is a successful finding, and the review has no need to propose a marginal change to justify itself.